**Model, role and workspace fields in Anthropic Python SDK 1.12.0**

Version 1.12.0 (2026-10-07) of the Anthropic Python SDK extended `/v1/models` with lifecycle stage fields and a lifecycle stage filter, and it added `line` to model objects. Model capabilities gained `disabled` among the thinking types, as well as web search and code execution support. RBAC (role-based access control) roles gained `display_name`, and their `name` field was deprecated. Listing workspaces gained the `include_default` parameter.